It is a junior account assistant's first week at an agency, and her manager has just added a marketing plugin to Claude and told her to get familiar with it. She doesn't know what operations it can run, how to choose the right account, or how files fit in.

Ad Library by Markifact ships with a skill for this moment, named `getting-started`. Its description says it teaches how to use the Markifact plugin in three areas: discovering and running marketing operations, selecting connections and accounts, and working with files. Markifact's listing says to use it for onboarding or for guidance on the plugin's workflow. That makes `getting-started` the skill that fits her first-week questions, while the plugin's other skill, `ad-library`, handles the searches of public ad libraries.